Customers of a code-migration service type in the repository they want converted, and typos are common. The founder worries about paying for model work on a repository that could never be attached, and sketches a cheap "can you see the files?" prompt to send first.

That probe is not needed to catch a bad mount. In Claude Managed Agents, a session is one run of a hosted agent, and repositories or files are attached to it as mounts, such as a `github_repository` mount with its `authorization_token`. Creating the session resolves these resources, so a misconfigured mount surfaces at `sessions.create()`, before any tokens are used.

The service wraps its error handling around that call and asks the customer to correct the repository details there. One limit applies: creation resolves resources but does not itself provision the sandbox, so success at this step does not mean a container is running.